**Briefing: Claude for Teachers for US K-12 schools and districts**

Anthropic announced in the Claude changelog that Claude for Teachers became available to K-12 schools and districts in the United States, K-12 meaning kindergarten through twelfth grade. The route is an Enterprise offering, through which a school or a district can bring Claude for Teachers to every teacher. Qualifying organizations pay nothing for it.

Four features come with the Enterprise offering. They are listed here with the general meaning of each term:

- **Single sign-on**, which lets people log in with one set of credentials issued by their organization.
- **Role-based access control**, which assigns permissions according to a person's role.
- **Domain capture**, which brings accounts that use an organization's email domain under that organization.
- **A K-12 data processing agreement**, a contract covering how a provider handles data on an organization's behalf.

The announcement addresses two groups of people. Teachers get the same teaching skills and connection to academic standards in all 50 states. Administrators, according to Anthropic, get the controls they need to roll out Claude for Teachers.

The changelog entry lists the product as Claude and the account type as Enterprise. Its illustration shows a filled-in district application form, used to verify a school district for Claude for Teachers.